**Text, tool additions, and tool removals in Go v2 system messages (Claude API)**

The blocks a system message accepts depend on whether it is beta in v2 of the Claude API Go SDK (API version `2026-10-21`). A standard `SystemMessageParam` carries text blocks only, as `[]TextBlockParam`. A `BetaSystemMessageParam` can also carry `tool_addition` and `tool_removal` blocks. A block made with `anthropic.NewBetaTextBlock("Be brief.")` has to be replaced when passed to `NewBetaSystemMessage`: put a `&anthropic.BetaTextBlockParam{Text: "Be brief."}` in the `OfText` field of the type that function expects, `anthropic.BetaSystemMessageParamContentUnion`.